**I've looked everywhere in the Claude for Government admin portal for the toggle that turns on tenant restrictions. Where is it?**

No such toggle exists, because nothing has to be enabled on the Claude for Government side. Tenant restrictions, which limit the tenants reachable from your agency's network, are triggered solely by the `Anthropic-Allowed-Tenant-Ids` header appearing on a request. The work happens on your network proxy: as soon as it starts injecting the header, the restriction is live. This also sets the scope. Only traffic going through that proxy carries the header, so only that traffic is restricted.